**How nextflow-development verifies a test run**

The `nextflow-development` skill in Anthropic's Bio-Research plugin checks an nf-core test-profile run, the small-data trial that precedes real data, in two ways. It lists the MultiQC report to confirm that the file exists, and it searches the Nextflow log for the completion message.

```bash
ls test_output/multiqc/multiqc_report.html
grep "Pipeline completed successfully" .nextflow.log
```

If the test fails, the skill refers to its `references/troubleshooting.md` file.